**MCP parameter rules and letter case**

A deny or ask rule written as `mcp__<server>__<tool>(param:value)` in Claude Code compares without regard to letter case. This applies to two parts of the rule: the parameter's name and the parameter's value. With the deny rule below, a call whose `repo` value begins with `ACME-PRIVATE` is blocked just like one beginning with `acme-private`. In settings files, these parameter rules for MCP tools are available from Claude Code v2.1.352.

```
mcp__github__create_pull_request(repo:acme-private*)
```